Replay Theater, a Claude Code mod from anthropics/claude-code-playground that replays a turn's file edits, includes handling for the MultiEdit tool, making one step for each edit. That code path is untested. Claude Code 2.1.280, the version the mod was built and tested on, has no MultiEdit tool, so the handling is there for builds that do have it.